**Why `component.md` became `/frontend:component` in Claude Code**

A file stored at `.claude/commands/frontend/component.md` was named `/frontend:component` instead of `/component` from July 10, 2025, because Claude Code 1.0.45 brought back subdirectory-based namespacing for custom slash commands. Authors of these commands gained two more options later that month. On July 19, version 1.0.54 gave the frontmatter a new entry, `argument-hint`, and on July 23, version 1.0.57 let a slash command specify a model.